Seven agents help a car-rental company with bookings, damage reports and fleet notes, all on self-hosted Claude Managed Agents. The administrator wants six of them examined for risky behavior and wants to skip a sandbox agent used only for practice.

Risk detection lets her choose which agents it reviews. With the `admin` role, a release that includes the feature and a credential that can call Claude Haiku 5.5 (`claude-haiku-5-5`), she follows three steps in the console on her server:

1. Select **Risk detection** and click **Turn on risk detection**.
2. Uncheck the practice agent, along with any other agent to leave out.
3. Click **Turn on for all agents**.

The third click launches the first check right away. That check sends the content of recent sessions to the company's inference provider, and the company is billed for the calls.